# Code review: testing evidence for a skill in a Claude Code plugin

**Pull request:** adds a `deploy` skill to the `skills/` directory of the team's Claude Code plugin.

**Author's testing note:**

```text
Wrote the skill with Claude, then asked it to ship a build
in that session. The skill triggered. Ready to merge.
```

**Reviewer, comment 1.** The note establishes that Claude found the skill, and nothing more. Whether the skill did what you intended is still open. Please report two separate results: whether Claude invokes `deploy` on the prompts it should, and whether the output matches your expectations on the occasions it is invoked.

**Reviewer, comment 2.** Testing in the authoring session weakens the evidence further. Whatever you discussed while writing the skill is still in context and will hide gaps in the written instructions. The check we need is a baseline comparison: gather a few realistic prompts, run each in a fresh session with the skill available, run each again with the skill turned off, and compare.

**Reviewer, comment 3.** Since the skill ships in a plugin, there is no need to do this by hand. Use this command:

```text
claude plugin eval
```

It runs every prompt in an isolated session both with and without the plugin, then scores the results with graders. You can define the graders, or the command can write them for you.

**Reviewer, comment 4.** The command exits non-zero when the score falls below a threshold. Let's gate CI on it, so that a later edit that drops the score under the threshold fails the build.

**Status:** changes requested.